**Finding the task ID in an MCP task creation message**

The ID of a newly created task is not a direct parameter of the message announcing it. In the Model Context Protocol's experimental `2025-11-25` tasks feature, it sits inside `_meta`, as `taskId` under `modelcontextprotocol.io/related-task`, and the params hold nothing else:

```json
{"jsonrpc": "2.0", "method": "notifications/tasks/created", "params": {"_meta": {"modelcontextprotocol.io/related-task": {"taskId": "786512e2-9e0d-44bd-8f29-789f320fe840"}}}}
```

The message carrying this metadata is the `notifications/tasks/created` notification, specified in SEP-1686 (Tasks, created 2025-10-20), a Final proposal kept as a historical record of that design.